A marketing startup wants a tool that makes short videos about whatever is popular and publishes them automatically. Its engineer, Leo, is unsure how to arrange the pieces around the Claude API.

This is a natural chaining workflow: a large task broken into sequential steps that build on each other, rather than one massive prompt. The steps run in this order:

1. Find related trending topics on Twitter.
2. Have Claude select the most interesting topic.
3. Have Claude research that topic.
4. Have Claude write a script for a short format video.
5. Create the video with an AI avatar and text-to-speech.
6. Post the video to social media.

Claude handles steps 2, 3 and 4, each as its own focused task. Finding the trends, producing the video and posting it are the remaining parts of Leo's pipeline.